On the dashboard of a warehouse inventory-reconciliation agent, a box labelled "What the agent is considering" never fills with words. The agent runs on Claude Managed Agents, and the frontend developer wired that box to the session's `agent.thinking` event, expecting Claude's reasoning to arrive inside it.

Nothing is broken. In a Managed Agents session, `agent.thinking` is a progress signal: it tells the client that work is under way, and it holds none of Claude's thinking text. No parsing change will pull reasoning out of it, because the text is not there.

The event still has a use. The developer can drop the text box and let `agent.thinking` drive a busy indicator, such as a spinner or a "Reconciling stock counts" status line, so warehouse staff can see that the session is active.